The server can refuse a remote session's tool request for the user's computer on several grounds, and Anthropic's Compliance API labels each one. An unreadable request gets `invalid_request` or `unsupported_protocol`. A canceled request, or a time when the server was not sending, gets `serving_disabled`. Failure to send by one route, where the session can have another, gets `not_served`, `bind_surface` or `tool_host_no_live_grant`. An unconfirmed linked computer is `unbound`, an unconfirmed trusted device is `trusted_device_required`, a blocking policy, setting or limit is `policy_refused`, and a missing approval is `no_approval`. The label sits in `code` on the `remote_tool_result` Control block in remote session messages.